The Claude GitHub App offers a way around the local upload that Claude Code's `claude --cloud` sometimes performs. If the repository is on GitHub, push your branch, install the Claude GitHub App on the repository, and start the session again. The cloud session then clones from GitHub, which avoids the bundle upload and the requirements that come with it.